The new Claude 3.5 Sonnet and Claude 3.5 Haiku were the two models that Anthropic named as supporting built-in source references in an announcement dated June 23, 2025. With either model, a developer could supply documents and receive answers that pointed to the exact passages used to produce them. The API feature providing these references is Citations.